**What kinds of jobs is Anthropic's xlsx skill for? Does anything involving a table count?**

Not everything with a table counts. The xlsx skill (`skills/xlsx/SKILL.md` in the anthropics/skills GitHub repository) is a set of instructions for Claude covering tasks where a spreadsheet file is the primary input or output. That includes opening, reading, editing or fixing .xlsx, .xlsm, .xltx, .csv or .tsv files, building a new spreadsheet, converting between tabular formats, and cleaning messy data such as malformed rows, misplaced headers or junk entries. The deliverable must be a spreadsheet file. The skill's description says not to trigger it when the main deliverable is a Word document, HTML report, standalone Python script, database pipeline or Google Sheets API integration, even if tabular data is involved.